**grant_required on one workspace but not another**

*We attached our bucket to one workspace with no trouble, so I assumed the whole org was approved. A second workspace returns `grant_required`. Why?*

Approval isn't always organization-wide. Anthropic can approve customer-owned storage for Enterprise Frontier Safeguards (in beta) for an entire organization or only for selected workspaces. If the approval doesn't cover a workspace, the Admin API's External Storage attach request returns a 400 error with `error.details.error_code` set to `grant_required`, and nothing is changed.

You can also see `grant_required` when registering or activating a bucket. Those steps involve no workspace, so there the message concerns your organization's approval.